**Worked example: from lead search to outreach with the Clarify plugin for Claude**

A sales rep wants to add prospects to the CRM and begin outreach from within one conversation. The rep's team keeps its CRM in Clarify, which appears in the plugins area of the Claude marketplace (claude.com/marketplace/plugins/clarify) under the tagline "Query your CRM. Create records. Ask anything." Once Clarify is connected, requests are written in ordinary language.

*Step 1: find prospects.* The rep asks for new leads that match the team's ICP, or ideal customer profile. Clarify's listing says such leads can be found directly from the conversation, and the plugin includes a tool named `find-leads`.

*Step 2: bring them in.* Next the rep asks to import those leads. Importing is also offered from within the conversation, and the plugin's tool set has `import-leads`.

*Step 3: organize them.* The rep requests a list for the new prospects. The listing states that the plugin can create tasks, lists and outbound sequences automatically. Its list tools are `get-lists`, `create-list` and `update-list`.

*Step 4: set up outreach.* Finally the rep asks for an outbound sequence and some follow-up tasks, both of which the listing names among the things the plugin can create. For campaigns, the plugin provides four tools: `create-campaign`, `get-campaign`, `list-campaigns` and `update-campaign`.